**Exercise: will this login to a self-hosted Claude Managed Agents server work?**

Background: `cma-server-admin login` signs a developer in to a self-hosted Claude Managed Agents server through an OpenID Connect (OIDC) identity provider. The basic form, run from the top of the extracted archive, is:

```bash
./cma-server-admin login https://cma.example.com
```

An administrator has registered an application with a redirect URI in the provider. Judge each case.

1. The developer types the server URL as `http://cma.example.com`.
2. The server runs on the developer's own machine, and the URL is `http://localhost`.
3. The registered redirect URI is `http://127.0.0.1/callback`, and the developer adds no flag.
4. The provider is Microsoft Entra ID, and the developer adds no flag.
5. The provider insists on a port in the redirect URI.
6. The developer wants a flag that nobody has mentioned.

**Answers**

1. Not allowed. A server URL has to use `https://`, and plain `http://` is limited to `localhost`, `127.0.0.1`, and `::1`.
2. Allowed, since `localhost` is one of those three hosts.
3. Correct. That is the standard redirect URI, and a `-listen` flag comes in only with a different one.
4. Incomplete. Entra ID needs `http://localhost/callback` registered, and the developer adds `-listen localhost:0`.
5. The administrator registers a URI with a fixed port, such as `http://127.0.0.1:8123/callback`. Developers then add the matching flag, which for that URI is `-listen 127.0.0.1:8123`.
6. Adding `-h` to the `login` command lists the other flags.